Someone looking for the local data of the contracts skill in the Claude for Healthcare plugin (GitHub repository anthropics/healthcare) will find it in `documents/`, not in a folder named after the skill. The reason is a naming rule in `plugins/healthcare/CLAUDE.md`: in the path `~/.claude/data/healthcare/<component-name>/`, the component is the bundled MCP server, so the server's name fills `<component-name>` and the skill's name does not.